Some students in a biology class finish ten minutes early, and their teacher is tired of handing out word searches. The science reference of Anthropic's `k12-lesson-differentiation` skill requires an anchor activity in every differentiated science lesson: a standard-aligned extension for early finishers. It must not be busywork, and it must require the foregrounded SEP, the NGSS practice the lesson centers on (for example, "Constructing Explanations").

The skill tells Claude to write the activity in student-facing language in `shared.anchor_activity`. It appears at the end of the lesson plan and is printed on all three worksheets, for the below, at and above tiers. An anchor activity that exists only as a description in the plan counts as a failure. In this biology room, any early finisher in any tier finds the task on their own sheet.